**When Claude Code refuses to delete a background session**

The right retry depends on why `claude rm` refused. If the session's worktree has unpushed commits and you accept discarding that worktree, the retry is `claude rm <id> --discard-unpushed <commit>@<worktree-id>`, which requires v2.1.260 or later. If Claude Code couldn't remove the worktree and you want its directory removed regardless, the retry is `claude rm <id> --force-remove-worktree <worktree-id>`, which requires v2.1.268 or later. In both situations, take the exact command from the `claude rm` message offering it.